Claude Duet (research preview) can save notes about a person's preferences, and over time it becomes more tuned to that person. Feedback works best when it carries the context or rationale along with the preference, so that Claude Duet can judge future cases. An example is: "This could have waited until the morning brief. Vendor updates only matter to me when a date or a price changes."